Swapping the model ID alone won't finish an upgrade away from Claude Opus 4.5 or Claude Sonnet 4.5 if the Claude Messages API requests end with a developer-written `assistant` message. That final message is a prefill, and the recommended replacements for both models don't accept it, so an alternative has to take its place. How urgent the move is depends on the platform. Partner-operated platforms follow their own retirement schedules. On Anthropic-operated platforms, all requests to Claude Sonnet 4.5 fail because it is retired, and the status of Claude Opus 4.5 is deprecated.